When a group no longer needs its own rule for an organization-owned plugin, its members can be returned to the organization-wide value. Members who belong to other groups may fall back to one of those groups' settings instead. An administrator of a Claude Enterprise organization gets this result through the Plugins API by deleting the group's installation setting: send `DELETE /v1/organizations/plugins/{plugin_id}/installation_settings/{target}` and put the group's ID, which starts with `rbac_group_`, in place of `{target}`.